Halfway through a home-renovation planning chat, the homeowner mentions tiling, so the app inserts a tile calculator at the front of Claude's function list. The Claude API conversation had been hitting the prompt cache until then, and the insertion breaks it.

Prepending a tool to the tools array mid-conversation is the likely cause. Declare the tile calculator from the very first request with `defer_loading: true`, and let tool search load it inline, instead of adding it to the array later. Two limits apply. If every tool carries `defer_loading: true`, the request fails with `At least one tool must have defer_loading=false`, so remove `defer_loading` from at least one tool. The tool search tool itself must never be deferred.